**`sandbox.filesystem.allowWrite` and failed writes in Claude Code**

`sandbox.filesystem.allowWrite` is the Claude Code list to which you add a folder when a sandboxed command needs to write there and the folder lies outside the writable folders of the Bash sandbox. On Linux and WSL2, make sure the folder exists. The list is the fix for only one of three cases. If the failed write targeted a hidden credential folder such as `~/.aws`, run the command outside Claude Code instead. If it targeted a protected path such as `.git/config`, edit that file outside Claude Code.